The MCP Governance Working Group never owns sections of the Model Context Protocol specification. Specification authorship is out of its scope, because protocol changes go through the SEP process, the project's proposal route, and through the relevant spec-producing Working Group. The group does have one connection to SEPs: it may sponsor a SEP that changes a governance process.